**The `[{problem, answer, answer_type}]` contract**

`[{problem, answer, answer_type}]` is the dataset contract for porting the Claude Cookbook's Python agentic search harness to a custom deep-research benchmark. Each row holds the question, the gold answer and the type of answer expected. Besides these rows, a port needs a few config lines and a grader function. The agent loop on the Messages API, `sample()`, doesn't change. The built-in usage below shows where the row `q` and the grader plug in.

```python
r = sample(q["problem"])
g = grade_response(client, GRADER_MODEL, q, r["text"])
```